**Scenario: a deployment that caps every session it starts**

A small publisher uses a Claude Managed Agents (beta) deployment to start sessions that research and draft news digests. The team gives the deployment a budget, which takes the same form as a budget on a single session:

```json
{"type": "limit", "max_list_cost": {"amount": "300", "currency": "USD"}}
```

The amount is in cents, so this is $3. The deployment applies it to each session that it starts, so every session has its own $3 ceiling.

One session gets a broad topic and searches heavily. The platform prices its consumption continuously at public list rates to produce the list cost that the budget compares against. After 45 minutes the non-token charges are:

- 120 web searches at $10 USD per 1,000, which is $1.20
- 0.75 hours of running time at $0.08 USD per hour, which is $0.06

Together they use $1.26 of the cap, leaving $1.74 for model tokens, which are priced at the list price of each model that served them. Searching this much means the session can afford fewer tokens.

Suppose token charges stand at $1.72 when the next model request begins. The total of $2.98 is under the cap, so the request is admitted. It costs 6 cents and runs to completion, bringing list cost to about $3.04. The platform then issues no further model requests.

The session is now idle with `stop_reason` `budget_reached`. It was paused and not terminated, so its history and its sandbox are still there when an editor looks at it.